**The four browser state changes**

Four kinds of browser state change are defined in the Claude platform's beta Messages API. Downloads account for three of them: `BetaBrowserStateChangeDownloadStarted` for a start, `BetaBrowserStateChangeDownloadCompleted` for a completion and `BetaBrowserStateChangeDownloadFailed` for a failure. The fourth, `BetaBrowserStateChangeTabOpened`, is named for a tab being opened. The union that holds all four is `BetaBrowserStateChange`.